**What `AWS default-chain credential resolve timed out` says about retries**

`AWS default-chain credential resolve timed out` doesn't appear on Claude Code's first stalled attempt. Before surfacing the error, Claude Code clears its credential cache and tries again. Seeing the message therefore means that the AWS default credential provider chain has stalled on repeated attempts. The next step is to test the chain outside Claude Code by running `aws sts get-caller-identity` in the same shell with the same `AWS_PROFILE`.